In an existing support operation, some criteria determine the SLA (service level agreement) or service offering for each ticket, the team ranks tickets in some way, and routing may or may not pick the support tier or product specialist. Finding out how each of these works is part of understanding the current support approach, a crucial step before automating ticket routing with Claude.